An AI agent that works in a shared channel with many people cannot simply borrow one person's connected accounts, as it would in a "single player" setup where one person chats with one assistant. Anthropic's answer for Claude Tag, its multiplayer AI experience, is to give Claude accounts of its own, configured by an admin and attached to the workspace. Permissions are then set for each channel and no longer for each user. Anthropic calls this access model agent identity.